A backend developer named Tomás wants his team to adopt a ticketing connector he found in Anthropic's public listing. In his request to the platform group he writes, "It's listed by Anthropic, so it has already been audited, and we can skip our own look at it."

That claim overstates what the listing means. Anthropic reviews connectors against its listing criteria before adding them to the Anthropic Directory at https://claude.ai/directory. Anthropic does not security-audit any MCP server, and it does not manage any either. A place in the directory shows that the connector passed the listing review, which is a different thing from a security audit. Before approving the server for Claude Code, the platform group should evaluate it themselves. Administrators can then restrict which MCP servers run in the organization to match that decision.